**`ContentBlockUnion`, `ContentBlockParamUnion`, `Message`, `MessageParam`: the names blur together for me. Which is which?**

Sort them by direction. The Claude Go SDK has one set of types for what comes back and another for what you send.

Received: the response is a `Message`, and its `Content` holds `ContentBlockUnion` items.

Sent: the conversation history is a `[]anthropic.MessageParam`, and tool results going back to Claude are `anthropic.ContentBlockParamUnion` values.

Among these four, `Param` in the name marks the outgoing side. A tool loop has to move Claude's reply from one side to the other so it joins the history, and a single call does that:

```go
messages = append(messages, resp.ToParam())
toolResults := []anthropic.ContentBlockParamUnion{}
```

`resp.ToParam()` turns the `Message` into a `MessageParam`.